`fallbacks: "default"` lets the Claude API's default routing choose the fallback model under server-side fallback, the beta that retries refused requests. When the request has a schema (structured outputs or strict tool use) and the requested model is Claude 5.5 or earlier, this setting skips models later than Claude 5.5, so the refusal can stand. Such a request reaches a later model only if that model is listed in `fallbacks`. The attempt then follows the later model's rules and in rare cases stops with `schema_enforcement_failed`.